Claude Fable 5.2 (`claude-fable-5-2`) carries a model-specific data retention requirement on Claude Platform: it requires 30-day data retention. The model isn't available under legacy zero data retention, abbreviated Legacy ZDR. The one exception is a case that Anthropic has expressly authorized; without that authorization, the 30-day requirement applies to use of the model.